**Claude Tag and the 44 missing tests**

Claude Tag handled a late-night CI problem that Anthropic engineer Sachin Malhotra recounted in his August 18, 2026 article. A colleague messaged him at 10pm that roughly 44 tests on a new service weren't firing. Claude found that the tests had disappeared when a feature flag was turned on that morning, and that reverting it would be safe. Malhotra asked the colleague to revert the flag. Claude pinged him on Slack 3 minutes later, verifying that the skip rules were removed and the error rate was back to baseline.